Show on Explore is the setting involved in listing an artifact on Explore, Claude's beta page for artifacts that coworkers share. Listing takes two things: the user shares the artifact with their company and keeps Show on Explore on. Anthropic's December 9, 2026 changelog entry adds a caution. When a coworker makes their own version of the artifact, that version may include the original artifact's files and any saved data that coworker can see.